Another matter's files are off limits during a SaaS agreement review unless the `Cross-matter context` setting is `on`. For teams with matter workspaces enabled in Anthropic's commercial-legal plugin, context and overrides come from the active matter's `matter.md`, and finished outputs go into `~/.claude/plugins/config/claude-for-legal/commercial-legal/matters/<matter-slug>/`. Claude receives these instructions from saas-msa-review, a skill in the claude-for-legal repository.